**Q: People on my team keep making the same query mistakes. Does the domain template in the Data Analyst plugin's data-context-extractor skill have somewhere to write those down?**

It does, in a section called Common Gotchas. This is a numbered list of pitfalls, each with an explanation, and it leaves room to set a "Wrong" approach beside the "Right" one:

```markdown
1. **[GOTCHA_1]**: [EXPLANATION]
   - Wrong: `[INCORRECT_APPROACH]`
   - Right: `[CORRECT_APPROACH]`

2. **[GOTCHA_2]**: [EXPLANATION]
```

The tips that accompany Anthropic's template say to document the gotchas prominently, and the reason they give is that "These save the most time".